**A retry loop waiting for data that isn't coming**

A bicycle-parts manufacturer on Claude Enterprise had activity recording switched off from Monday to Thursday. Once it was back, a developer added a loop to the sync job that re-queries those days every hour, expecting late records to trickle in. They never do.

The loop can be deleted. When the Compliance API is re-enabled, two things resume from that moment forward: Activity Feed recording, which supplies organization-wide activity events, and, for Claude Enterprise organizations, capture of local session transcripts. Neither is backfilled for the time the Compliance API was off, and that activity and transcript content can't be recovered.

The job should mark Monday to Thursday as unrecorded and continue from the re-enable time. One exception applies to organizations enrolled in Access Transparency: those events were recorded during the off period, and the Activity Feed returns them now.